**Handling a validation code you have never seen**

*I hardcoded all the marketplace validation codes into an enum and raise on anything else. The list is fixed, right?*

It isn't fixed. The Plugins API for Claude Enterprise organizations might add new codes to its marketplace validation reports, the reports returned by `validate_repository` and `validate_archive`. Raising on an unknown value would break your tooling when that happens.

The code's position in the report tells you what it means. An unfamiliar value in `manifest_error_code` means the content could not be validated. One on a `plugin_errors` entry means a synchronization would skip that plugin. One attached to a warning means validation found no reason to skip the plugin. Add a fallback branch for each of those three locations and treat the code itself as an unknown string.